Public authorities, organizations doing large-scale processing of special categories, and those carrying out large-scale systematic monitoring are the cases in which a Data Protection Officer has to be appointed. Separately, processing that is likely to put individuals at high risk triggers a data protection impact assessment, or DPIA. Both obligations are attributed to the General Data Protection Regulation (GDPR) by `compliance-check`, a skill in Anthropic's legal plugin for in-house teams.